**Two reminders in one Claude response**

A request for a "Dr appt" reminder and a "Taxes due" reminder can come back from Claude as a single tool call that holds both `set_reminder` invocations. Without help, Claude often sends such calls as separate requests. The grouping becomes much more likely once the developer implements a tool that accepts a list of other tool calls, named `batch_tool` in the Claude Academy course "Claude with Google Cloud's Vertex AI". The course describes a higher likelihood of grouping and does not specify a model version.